User profiles for a promptable offering are assigned per end customer when you offer Enterprise Frontier Safeguards (EFS). An end customer is one of your own customers, and each gets a single user profile. There is one variation: if an end customer serves Claude to its own customers, use two user profiles for that end customer.